**Q: I keep seeing Copy.ai mentioned alongside Claude. Is it just a tool for writing blog posts?**

No, its scope is wider than that. Copy.ai is a go-to-market (GTM) AI platform, and its aim is to let go-to-market teams concentrate on strategy rather than routine, time-consuming tasks. Anthropic's case study on the company says the platform is used by millions of professionals to simplify their most critical GTM workflows. Content creation is one of those workflows, but the software also handles localization, outbound prospecting and deal coaching. Claude powers many of these capabilities, which is why the two names appear together.